**`anthropic-beta` and `--beta` both accept commas or repetition**

`anthropic-beta`, the Claude API header that enables beta (experimental) features, can hold several names separated by commas:

```http
anthropic-beta: feature1,feature2,feature3
```

The Claude API reads every such header, so three headers with one name each are equivalent. `--beta`, the Claude Platform CLI's flag, offers the same choice:

```
--beta feature1,feature2
--beta feature1 --beta feature2
```

Repeating the header fails to enable everything on Claude Models on Google Cloud (Google managed), since only one `anthropic-beta` header is read there.